# Questions and answers: destinations, rules and credential rotation in the Claude Code agent proxy

These answers concern activities in the Compliance API feed at `GET /v1/compliance/activities`. An agent proxy credential holds a secret that the proxy injects into requests that Claude Code sessions send to approved external services.

**What is an agent proxy destination?**
It is a server that can receive a session's allowed outbound requests when a rule sends them there. The requests go to the destination in place of the host that each one names. Creating a destination produces a `ccr_agent_proxy_destination_created` activity, whose object type is `CcrAgentProxyDestinationCreated`.

**Can editing a credential's settings swap in a new secret?**
No. An update, which appears as `ccr_agent_proxy_credential_updated`, is limited to the display name and the allowed host patterns. Replacing the secret material requires a rotation.

**How does a rotation event show its effect on destinations and rules?**
The `ccr_agent_proxy_credential_rotated` activity has two numeric fields. `destinations_repointed` is the number of destinations that referenced the old credential and now reference the replacement. `rules_repointed` is the same count for agent proxy rules. An excerpt might read:

```json
{
  "type": "ccr_agent_proxy_credential_rotated",
  "destinations_repointed": 1,
  "rules_repointed": 3
}
```

Here one destination and three rules moved to the replacement credential.

**Which identifier on the rotation event is the old one?**
`previous_credential_id` holds the credential that was replaced. `credential_id` holds the replacement, which is the one that the repointed destinations and rules now reference. Both use the form `apc_01HX...`.